**Q: We have a validation program, regular audits and basic 21 CFR Part 11 compliance. That earns the top compliance score in Anthropic's Life Sciences AI Adoption Index, doesn't it?**

No, that profile is the middle level. The index, a self-assessment in Anthropic's Enterprise AI Transformation Guide for Life Sciences, places an established validation program, regular audits and basic 21 CFR Part 11 compliance at Growing capability (3–4) for regulatory and compliance readiness. Transformation ready (5–6) calls for proactive controls, automated audit trails and AI outputs validated for submission. At the other end, Building foundation (1–2) describes reactive, manual controls and AI outputs that are not audit-ready.